A solo developer running a language-tutoring site hears that a friend's company can send far more traffic to the Claude API than hers can. She looks for a plan selector she might have skipped at signup and finds none.

The difference comes from usage tiers. A usage tier is the level that defines an organization's Claude API limits, and examples include Start, Build and Scale. Organizations are placed on a tier automatically, based on two things: usage history and account standing. Two organizations can therefore have different limits without either having picked them.

Placement is not permanent. As her tutoring site keeps using the API, her organization can move to a higher tier over time. To see where she stands today, she opens the Rate limits page of the Claude Console at `platform.claude.com/spending/rate-limits`, which shows the tier and its current limits.